Thinking blocks, the content blocks in which Claude returns its reasoning, have stable status as a Claude Platform feature. Stable support covers the Claude API, Amazon Bedrock, Amazon Bedrock (bedrock-runtime), Claude Platform on AWS, Claude Models on Google Cloud (Anthropic managed), Claude Models on Google Cloud (Google managed) and Microsoft Foundry. The feature is eligible for zero data retention (ZDR), although restrictions apply to Covered Models.